A backend engineer named Tomás gets a message from the desktop team: users of their Mac fitness-coaching app press the button to enter a live class and never get in. Nobody knows whether the server or the app is at fault.

The Zoom plugin in Anthropic's knowledge-work-plugins repository includes a macOS troubleshooting guide for the Zoom Video SDK, and its entry "Session join fails" names two checks. The first concerns the token used to join: verify that it is valid and look at its expiration. The second spans both teams: confirm that the app and the backend use matching Video SDK credentials.

Tomás can therefore split the work cleanly. He inspects a token from a failed attempt to see whether it is valid and unexpired, then he and the desktop team compare the Video SDK credentials configured on each side.